Priya has inherited a half-finished Unity game that embeds live video through the Zoom Video SDK, and she wants a short list of what usually goes wrong before she starts hunting bugs. Anthropic's knowledge-work-plugins repository on GitHub has one. Under `partner-built/zoom-plugin` sits the Zoom plugin, a Claude plugin for planning, building and debugging Zoom integrations, and its Video SDK skill includes a guide titled "Unity Common Issues" at `skills/video-sdk/unity/troubleshooting/common-issues.md`.

The guide covers four problem areas, each with two checks:

- an API from the native docs that is missing in Unity
- join/session event issues
- platform build permission problems
- rendering/state mismatch

Priya can sort her bug reports into those four groups and work through the matching checks, which deal with wrapper support, token validity and event binding, microphone and camera permissions, and scene state.